Rotating a key should be routine for the C# backend of a language-tutoring app that calls Claude through AWS. The developer copies the running client with the new key, yet requests keep authenticating with the old one, and the upgrade to the packages built on `Anthropic` v13 is the only recent change.

The C# cloud platform clients keep the credentials they were built with. The Bedrock, Bedrock Mantle, Foundry, Google Cloud and AWS clients and `AnthropicVertexClient` determine how to authenticate at build time, and most of them use the `Authorization` header for it. Their releases that depend on v13 (API version `2026-10-21`) ignore an `ApiKey` or `AuthToken` set through `WithOptions`, the method that copies a client with changed options.

To use another key with `AnthropicAwsClient`, build a new client and put the key in the `ApiKey` property of `AwsClientOptions`.